Anyone on the internet can file an issue on an open-source project, and the maintainer's triage agent reads each one through a tool before acting. She wonders whether wording planted in an issue could affect the server's checks on later actions.

It can. With the `auto` permission policy in Claude Managed Agents (beta), the server allows, denies or pauses each tool call, and it can read earlier tool results when doing so. Text in a result, such as an issue body, can therefore influence how a later call is evaluated.

So pair `auto` with four other limits:

- limited networking (`networking.type` set to `limited` on the environment, with only the hosts the agent needs)
- a key with narrow permissions
- a budget
- an alert on idle sessions

For any tool that text in a result should not be able to trigger, use `always_ask` instead.